The `anthropic-priority-*` response headers on the Claude API describe Priority Tier capacity, the committed tokens per minute in the legacy service tiers feature. They accompany requests that use `service_tier="auto"` with a model that has a Priority Tier commitment. Input tokens and output tokens each have a limit, a remaining and a reset header, and the reset headers hold timestamps:

```text
anthropic-priority-input-tokens-limit: 10000
anthropic-priority-input-tokens-remaining: 9618
anthropic-priority-input-tokens-reset: 2025-01-12T23:11:59Z
anthropic-priority-output-tokens-limit: 10000
anthropic-priority-output-tokens-remaining: 6000
anthropic-priority-output-tokens-reset: 2025-01-12T23:12:21Z
```